The cold-start-interview skill in the employment-legal plugin (anthropics/claude-for-legal) supplies a rationale for Claude to offer if a user pushes back on the time setup takes. Its argument is that every command in the plugin reads from the configuration the interview writes, so a generic configuration gives generic output: a default jurisdiction table, a default list of high-risk termination flags, a default escalation matrix, and a review that treats California and Texas the same way. Telling the plugin the actual footprint, the actual hiring and termination triggers, and the actual reporting lines is what makes the output specific.